# Decision guide: do the self-hosted sandboxes for Claude Managed Agents fit your setup?

The anthropics/anthropic-cli repository has a `sandboxes/` directory for hosting Claude Managed Agents sandboxes yourself. Compare your situation with the cases below.

**You need to run many sessions at once, isolated from one another.** This is the case it serves. A dispatcher, a sandbox image and a Helm chart together give each session one gVisor pod on a Kubernetes cluster, under the kubernetes-sigs Agent Sandbox controller.

**Your cluster is GKE, EKS or something else.** The chart supports GKE, EKS and other clusters with gVisor. Known gaps exist and are listed in the chart's install guide, so check them before committing. The chart ships with each `sandboxes-vX.Y.Z` release, under the same version, as `oci://us-docker.pkg.dev/anthropic-public-registry/sandboxes/charts/cma-sandboxes`.

**You call the API through a custom base URL.** No separate build is needed. The same pieces run against `https://api.anthropic.com` or against your own base URL, and all that differs is the base URL in one Kubernetes Secret.

**You already use the `ant` CLI and don't want it altered.** The sandbox code changes nothing in the CLI. Because `sandboxes/` is a Go module of its own, defined by `sandboxes/go.mod`, its dependencies don't enter the CLI's module, and the dispatcher is a separate binary.

**You want to know the license.** The Apache License 2.0 covers everything under `sandboxes/`.